**Create requests accept async tool results**

A create request (`"thread": {"type": "create"}`) for a Claude API message thread, in beta, takes every async tool result that a request without `thread` would take. When you replay a conversation after `thread_not_found`, you should therefore include new `tool_result` blocks that have `status: "running"`, along with later blocks for those calls. Continue requests are stricter: such a block in one of them can bring back the 404, even right after the replay. That repeat error does not always mean that the API failed to store the conversation.